Last month Tomás, a freelance translator, got tired of his task list popping up inside Claude and shut it off. Now deadlines are stacking up, "Show my open tasks" gets him nothing, and he wants the list back.

What Tomás did was set a tool of an interactive connector (a connector that shows a service's app inside a Claude conversation) to **Blocked**. He reverses that in the same place, by selecting **Needs approval** or **Always allow** for the tool.

In claude.ai on the web or the Claude desktop app, that place is https://claude.ai/customize/connectors/yours: he selects the connector and finds **Interactive tools** under **Tool permissions**. In Claude for iOS or Android, he selects **+** in the message box, then **Connectors**, then the connector. With **Always allow**, Claude skips asking him before it uses the tool.